**Questions and answers about MCP tools**

*What does "model-controlled" mean for a tool on a Model Context Protocol (MCP) server?*

It means that Claude is the party in charge. A tool is a function that the server offers, and Claude determines when to call it. Claude then works directly with whatever the function returns in order to complete its task.

*Does the user or the app have to tell Claude which tool to pick?*

No. Consider a request to calculate the square root of 3 using JavaScript. Claude sees that the task requires running code and turns to a JavaScript execution tool to produce the answer. The choice of tool is made without any prompting from the application or from the user.

*When should a developer build a tool?*

Build one when the aim is to give Claude an additional capability. Code execution is an example: the tool adds something that Claude can do while handling a request.

*Should every feature of an MCP server be a tool?*

Tools are one of three primitives, alongside resources and prompts, and the way to choose is to ask who needs to control the functionality. Tools serve the model by extending Claude's capabilities. Resources serve the app by bringing data into its UI. Prompts serve users by offering predefined workflows.

*Is that a strict rule?*

It is a high-level guideline, meant to be applied to the specific use case. For each planned feature, identify whether Claude, the application code or the user should be making the decision, and let that answer point to the primitive.